**We want Claude inside our own product, not just as a coding helper. My understanding is that Anthropic offers an API for that, plus some tool for testing prompts. Is that correct?**

Yes, on both counts. Anthropic's coding solutions page (claude.com/solutions/coding) says developers can integrate Claude's capabilities into their apps and "deliver production-grade solutions faster." Anthropic's API is the piece that lets you customize how Claude fits into your solution. The prompt tool you have in mind is the Workbench, where you improve and evaluate your prompts. Anthropic also points to rich docs and tooling, which it says can "Turn anyone into an AI developer." That phrase is Anthropic's own claim about its developer materials.